**Why are actor fields missing on some Compliance API activities?**

*Hi, I'm new to this. My parser crashes now and then because an activity has no email or IP address. Is the feed broken?*

The feed is working as designed. In the Claude Compliance API Activity Feed, `actor.type` is a discriminator: a field that tells you which kind of actor performed the activity, and so which other fields to expect.

`actor.user_id` and `actor.email_address` are present when `actor.type` is `user_actor`. `actor.ip_address` and `actor.user_agent` are absent on some actor types, for example `anthropic_actor` and `scim_directory_sync_actor`. Have your parser branch on `actor.type` first, and read any of these four fields only after that check.